**The `name` namespace check in the MCP Registry**

The `name` field of `server.json`, the metadata file for a Model Context Protocol (MCP) server, contains a namespace, as in `io.github.my-username/weather`. The MCP Registry, currently in preview, verifies that the publisher controls that namespace, whichever authentication method is used. The check does not extend to a remote server's URL: the Registry does not verify that the publisher controls it.